`BetaManagedAgentsBedrockSessionThread` is the object type returned by Get Session Thread (Amazon Bedrock), an endpoint of the Claude API's beta Managed Agents interface. An object of this type represents an execution thread within a `session` on Amazon Bedrock. Callers receive it in response to `GET /anthropic/v1/sessions/{session_id}/threads/{thread_id}`, and it describes the thread that the path identifies.